A colleague has asked you to review the kiln-booking agent she built for a pottery studio. You'd like a second pair of eyes on its security, but you don't want a tool altering her configuration while she's away.

Claude Code ships with the Claude API skill, whose `managed-agents-secure` command checks a Claude Managed Agents (beta) agent, its environments, and its vaults against Anthropic's secure deployment guide. Prepare two things first: update Claude Code, and set up the `ant` CLI for the workspace that holds the agent. Then run:

```text
/claude-api managed-agents-secure
```

The command changes nothing, so her setup stays as she left it. Its report lists each setting to change together with the recommended value, plus the questions that only you can answer. Making the changes remains a separate step for you and your colleague.